**Preserved thinking in brief**

Preserved thinking, on the Claude API, ties every `thinking` block to the conversation it came from. The block's `signature` holds a record of the top-level `system` prompt, the set of `tools`, every message preceding the block, and the model that wrote it. Once the client returns the transcript in a later request, the API rebuilds that record from the request's contents and insists that the two agree. The check applies to Claude Fable 5.1 and 5.2, Claude Mythos 5.1 and 5.2, Opus 5.5 and later, Sonnet 5.5 and later, and Claude Haiku 5.5.